Strict tool calls have two streaming quirks on the Claude Messages API. First, the `input` might arrive all at once at the end of the call. Second, the `tool_use` block can stay open, meaning that no `content_block_stop` event is sent for it. An open block is always the last one, because no block follows it. Tool calls should be run only when the stop reason is `tool_use`.